**Q: I'm new to this and a bit puzzled. Slack is just chat, so what would the Brand Voice plugin even look for in there?**

According to the search strategies in Tribe AI's Brand Voice plugin, Slack channels hold informal brand discussions, decisions and evolving brand voice patterns. The discover-brand skill looks for channels such as #brand, #marketing, #brand-voice, #style-guide and #creative, and it checks channel topics and descriptions for brand-related content. It also searches messages for terms including "brand voice" and "brand update", as well as "brand guidelines", "tone of voice" and "style guide". Pinned messages in #brand and #marketing are part of the search too.